A developer adding file support to a Rust application on Claude Platform might look for a beta header to switch on first. There is none to set for the Files API in the Anthropic Rust SDK. Sending a file up, saving one that Claude created, listing files, reading a file's metadata and deleting a file all start from a single accessor on the client, `client.files()`, as in this call that sends a prepared `Upload` value:

```rust
let file = client.files().upload(upload).await?;
```